PHP developers who want code intelligence and diagnostics inside Claude Code can get them from Intelephense, a PHP language server. Anthropic connects that server to Claude Code through a plugin published in its `claude-plugins-official` GitHub repository, which is also the home of the Claude Code marketplace of the same name. The plugin is called php-lsp, and its folder in the repository is `plugins/php-lsp`.